Client Signals is a feature of Zocks, the AI assistant for financial advisors listed on the Claude Marketplace. It detects life events, including inheritances, job changes, and retirements, from every client conversation and flags them for outreach. Zocks presents the feature as a way to catch life events before clients leave, "so no household goes quiet unnoticed."